Revoking a mystery certificate authority (CA) does not close the matter if its origin stays unknown. On a Claude Enterprise MCP tunnel, a listed CA that nobody can account for might be an older one that an install continues to serve, so that possibility gets checked first. A CA that remains unexplained afterward calls for the compromised-tunnel response as well, revoked or not. The check and the revocation are both handled with an Owner through "Revoke an unused certificate".